**`[]` versus `prefix_binding_mismatch` in a cross-model replay**

`[]` and `prefix_binding_mismatch` were the two results recorded on 2026-10-14 when a thinking block from Claude Sonnet 5.5 or Claude Haiku 5.5 was replayed to Claude Opus 5.5 through the Claude API. The empty list, meaning no findings, came back when the history was left as it was. After the first user message had been edited, Claude Opus 5.5 dropped the block and reported `prefix_binding_mismatch`, the finding for changed content ahead of a preserved thinking block.